**Calling the organization webhooks API over raw HTTP**

Developers who manage organization webhook endpoints through Anthropic's SDK or CLI set no beta header themselves, since those tools attach it. In the Python SDK, for example, this call needs nothing extra:

```python
import anthropic

client = anthropic.Anthropic()
endpoints = client.beta.organization.webhooks.list()
```

Anyone who writes the HTTP requests by hand has to supply it, because the feature is in beta on the Claude API. Each request to a path under `/v1/organizations/webhooks` should include `anthropic-beta: webhooks-2026-10-07`.